**Q: We already proved we own the Google Cloud project in the URL, so why would a data controls update fail with `gcp_project_not_verified`? And a colleague saw `region_not_supported` too.**

On the Claude API beta endpoint Update Google-Managed Project Data Controls, `gcp_project_not_verified` (HTTP 400) refers to the Google Cloud project that holds the key or bucket. It means that your organization has not proved that it owns that project, so check where the key or bucket you named is held.

`region_not_supported` (also HTTP 400) is returned when the request names a region code that the control does not take from your organization. Region codes, such as `us` or `eu`, are the keys of the `external_key_ids` and `buckets` maps. In both errors the message names the field.